**Comparison: Three Skills in Quora Ads Optimizer and the Conditions They Work Under**

Automations.app makes a Claude marketplace plugin called Quora Ads Optimizer - Automations.app. Its Quora Ads skills, the named components that each take on one task, range over question, topic and keyword targeting, Promoted Answers, creative, bidding, conversion tracking, attribution, reporting and campaign optimization. Three of the skills have descriptions that pair a task with a condition on how it is done.

| Skill | Task | Covers | Stated condition |
|---|---|---|---|
| `quora-ads-campaign-plan` | Plan | Campaign objectives, ad-set structure, budgets, measurement | Does not create anything |
| `quora-ads-bidding-pacing` | Diagnose | Bids, targets, pacing | Recommendations stay within the approved budget |
| `quora-ads-creative-brief` | Draft and review | Text, image and video concepts | Works by question intent and verified landing-page claims |

Budget figures in both of the first two skills, but in different roles. For `quora-ads-campaign-plan`, budgets are among the things being planned, next to objectives, ad-set structure and measurement. For `quora-ads-bidding-pacing`, the approved budget is the boundary that its recommendations on bids, targets and pacing must respect.

The conditions also differ in kind. The planning skill is limited in action, since it produces a plan without creating anything. The bidding skill is limited in what it recommends. The creative skill is guided by two reference points when it drafts or reviews Quora Ads concepts: question intent, and landing-page claims that are verified.